# Shortening a conversation that has async calls

The Claude Messages API has two compaction methods, and they treat async tools differently. Compaction on demand is requested with the `compaction` parameter and returns a `compaction` block. Compaction at a token threshold is a `context_management` edit.

The difference concerns two kinds of `tool_result`. A running result has `status: "running"`, and a late result follows an earlier result of the same call. Threshold compaction works with async tools. The `compaction` parameter does not: if `messages` contain either kind of result, the request fails with the 400 error `` `compaction` cannot be used with a running or late `tool_result` ``. Waiting for the calls to finish is no remedy, since the rule still applies after every call has ended.

Recovery starts by leaving the parameter out. What comes next depends on whether compaction on demand already placed a block in `messages`.

| `compaction` block from compaction on demand in `messages` | Way forward |
|---|---|
| Absent | Use compaction at a token threshold. |
| Present | Threshold compaction is rejected. Turn the async calls into ordinary calls, each with one final result, to use the `compaction` parameter again. |

Converting calls invalidates the prompt cache from the first edited message on, and it can fail the prefix check when responses have thinking blocks.

Removing a custom tool's definition from the request after its call has ended fails for a similar reason. An old running result still requires that definition for as long as it stays in `messages`. A request can therefore return `only when the call's tool is a custom tool that the request defines` without sending any new result. The error's path identifies the running result, and dropping only the call's late result leaves the error in place.